Typed constants of the form `anthropic.ModelClaude*` do exist in the Claude API Go SDK, yet they trail behind model launches. A particular SDK release may include them only for previous-generation models. The existence of a constant is therefore no reason to select a model. Before assuming that a current model has one, check the SDK release notes. A plain string id such as `Model: "claude-opus-5-6"` avoids the question, since it works for every model on every SDK version.